**Q: Checking my understanding of `anthropics/commerce-agents`: the merchant agent's writes don't take effect directly, correct? And if I want both agents, do they share one module?**

You're right about the writes. The merchant agent serves an operator over a `MerchantBackend`, and each of its writes is a staged change that the host applies. The shopping agent, by contrast, serves a customer over a `StorefrontBackend`.

The two roles don't share a module. When you ask `/scaffold-commerce-agent` (from the commerce-builder Claude Code plugin) for both, the plan is two sibling modules, each with its own backend, config, skills directory, and sessions. They can still live in a single process: `examples/retail/api/main.py` in the repository mounts both that way.